"I found a plugin that builds web apps from a description, but I've never registered with the company behind it. What do I do first?" The question comes from Tunde, a driving instructor who wants a simple lesson-booking app and is looking at Exotool in the Claude plugin marketplace.

The Exotool listing gives two starting steps. First, Tunde connects the Exotool connector, which comes with the plugin. Second, he signs in. Having no Exotool account does not block him, because a user without one can sign up on the sign-in page itself.

The account matters because the work happens there. Claude designs the app's screens, logic and stored data in the user's Exotool account, and Exotool compiles them into code. Once Tunde has connected and signed in, he can begin describing the Progressive Web App (PWA) that he wants.